"PRICE TO CONFIRM" is an acceptable thing to hand a business owner, while an invented price on a live web page is not. To keep such placeholders few, Claude is directed to gather every open question into one request before rewriting: prices, response time, service towns, the license number as it should appear, and details that conflict, such as Saturday hours that differ between the site and the Google listing. Unanswered items stay as visible gaps, never guesses. The procedure comes from content_rewrite.md in the seo-ai-visibility skill of Anthropic's small-business plugin.